Fixing a typo in one recipe file shouldn't take three helper agents, but that is what a meal-kit company's Claude content agent did. The developer considered removing its delegation tools, though they are valuable when forty recipes need translating side by side.

A prompt addition keeps the tools and curbs the excess. When Claude overuses subagents (helper agents that it delegates to), Anthropic recommends stating when they are and aren't warranted:

```text
Use subagents when tasks can run in parallel, require isolated context, or involve
independent workstreams that don't need to share state. For simple tasks, sequential
operations, single-file edits, or tasks where you need to maintain context across steps,
work directly rather than delegating.
```

By these criteria, the typo is a single-file edit that Claude handles itself, while the translations can run in parallel and qualify for delegation.